A 7% increase in viewers who went on to come to the site, sign up and become subscribers followed the addition of AI-generated descriptions to Scribd's document pages. The descriptions were produced by Claude. A description visible at first glance gives a user more context about a document without requiring a full read. Both the figure and that explanation come from Scribd's Senior Director of Product, Steve Neola, in Anthropic's case study on Scribd, Inc.